An editor at a gardening magazine has saved an AI-generated answer about pruning fruit trees. It shows a few links and sounds confident, but he cannot tell whether those links support each statement in it.

His question matches `ai-answer-evidence-review`, a skill in AI Search & SERP, the Claude marketplace plugin by Automations.app. According to its listing, the skill audits a captured AI answer, meaning one already saved, as his is. The audit covers three things: whether the answer's claims align with the sources visible alongside it, the citation status, and uncertainty. The skill does this without treating generated text as verified fact. That condition fits the editor's case, since he wants the wording checked against what the answer actually shows as sources rather than accepted because it reads well.